**What's the data handling status of Claude's effort parameter: zero data retention, HIPAA?**

Effort is eligible for both. For zero data retention the status is eligible, with restrictions applying to Covered Models, and for HIPAA it is eligible. The endpoint this covers is `/v1/messages` with `effort`, meaning a Messages API request that sets how many tokens Claude spends through `output_config.effort`. With the Python SDK and Claude Opus 5.6, such a request looks like this:

```python
client = anthropic.Anthropic()

response = client.messages.create(
    model="claude-opus-5-6",
    max_tokens=4096,
    messages=[{"role": "user", "content": "Compare REST and GraphQL"}],
    output_config={"effort": "medium"},
)
```

Because the zero data retention status has that Covered Models qualifier, check whether your chosen model falls under it.